Optional location collection for product features applies in Claude's consumer products, including Claude Free, Pro and Max. When a user works with a feature that benefits from location data, Claude may use that user's IP address to determine a coarse-grained location. Coarse-grained here means the city/region level. Because this collection is optional, the user can disable it from the privacy dashboard.